Product, Process and Performance Discernment are the three evaluation skills in the AI Fluency framework, covering an AI's outputs, its approach to a task and its behavior in the interaction. Used together, they help ensure that collaboration with AI stays guided by thoughtful human judgment. Claude Academy's AI Fluency Framework Foundations course states that even the most advanced AI systems benefit from human judgment and oversight.